**Schema proposal: two tables for tracking Message Batch jobs**

Our translation service submits work to Claude through the Message Batches API, which accepts many Messages requests in one call and handles them asynchronously. We propose storing batches and their requests separately.

*Table `batch_items`* has one row per entry in the `requests` list that we send when creating a batch. An entry consists of a `custom_id` and a `params` object, so the table has a column for each. The `custom_id` identifies the request and has to be unique. We size its column at 64 characters and add a check against `^[a-zA-Z0-9_-]{1,64}$`, which rejects empty strings and anything other than alphanumeric characters, hyphens and underscores. The `params` column stores the standard Messages API parameters as JSON.

*Table `batches`* mirrors the object that the create call returns:

| API field | Example value at creation |
| --- | --- |
| `id` | `msgbatch_01HkcTjaV5uDC8jWR4ZsDV8d` |
| `type` | `"message_batch"` |
| `processing_status` | `"in_progress"` |
| `created_at` | `2024-09-24T18:37:24.100435Z` |
| `expires_at` | `2024-09-25T18:37:24.100435Z` |
| `ended_at` | `null` |
| `cancel_initiated_at` | `null` |
| `results_url` | `null` |

The last three columns must be nullable, since the example response has no value for them yet. The two timestamps that are filled in sit 24 hours apart.

The remaining field, `request_counts`, is a nested object, and we flatten it into five integer columns named after its counters: `processing`, `succeeded`, `errored`, `canceled` and `expired`. For a freshly created batch of two requests, the inserted row holds 2 under `processing` and 0 under the other four.